# Precedence rules for provided MCP servers in Claude Code

A *provided server* is a remote MCP server that an administrator lists under the `managedMcpServers` managed setting, supported in Claude Code v2.1.259 and later. Because users keep their own servers, definitions can overlap, and a fixed set of rules settles which one loads.

Against user-side configuration, the provided server wins. It outranks a server of the same name in local, project or user scope. For plugin servers and claude.ai connectors the comparison is by address: a provided server outranks one that points at the same URL.

Against `managed-mcp.json`, the file for exclusive control of MCP, the order reverses. Claude Code loads the servers from the file alongside the provided ones, and on a shared name it uses the file's definition.

Filters treat provided servers asymmetrically. The allowlist, `allowedMcpServers`, is skipped for them, so they need no entry there. They also continue to load when `strictPluginOnlyCustomization` locks the `mcp` surface. The denylist does apply: a matching `deniedMcpServers` entry in managed settings or in user settings blocks a provided server.

Command-line flags depend on whether `managed-mcp.json` is deployed. Without it, a server passed through `--mcp-config` under a provided server's name takes that server's place for one run. The substitute does not inherit the allowlist exemption and is checked against `allowedMcpServers`. Also without the file, `--strict-mcp-config` leaves out provided servers together with all other configured servers. With the file deployed, both flags follow exclusive-control behavior instead; for instance, `--strict-mcp-config` makes Claude Code exit at startup.